**Decision guide: where does my concern about the MCP project go?**

The Model Context Protocol (MCP) project routes each kind of concern to a different place.

**Someone's behavior in a channel, repository or meeting.** This falls under the Code of Conduct. Write to mcp-coc@anthropic.com. Community Moderators take the report under the Contributor Ladder, and they bring in Core Maintainers when escalation is needed.

**Behavior that looks risky but may be by design.** Compare it with the trust model in the project's `SECURITY.md`. Four behaviors are treated there as intentional: stdio command execution, denial of service by a stdio peer, server side effects, and LLM-driven tool invocation. The same file lists what stays in scope and what a report should contain.

**A security question that is not a report.** Ask the Security Interest Group in `#security-ig`. Asking which repository a report belongs to is one such question.

**A vulnerability with no evidence of exploitation.** File a private advisory at `github.com/modelcontextprotocol/<repo>/security/advisories/new`, and keep it out of public issues, discussions and pull requests. Such a case is not an escalation event under the EU Cyber Resilience Act (CRA).

**A vulnerability that is being actively exploited, or a severe incident.** The route is again a private advisory on the affected repository, because the advisory doubles as the project's emergency security reporting mechanism. The difference is in the opening: state at the very start of the report that the vulnerability is being actively exploited or that an incident is under way.